**Q: Do I need to save my website logins a second time for Claude Duet?**

No. Claude Duet draws on the same saved logins as Claude, so there's no separate list to build. Saved logins work in Claude Duet except in the Android and Windows apps.

Pay attention to what "Always allow" means here. With a login in that mode, Claude Duet can sign in without asking after you send it a message, and that includes tasks it starts for you. It may still ask you to approve a sign-in. Choose that mode only for sites where you're comfortable with such autonomy. The feature is in beta and rolling out gradually on Pro, Max, and Ultra plans in the US.